A developer adapting a payer's review workflow has a request carrying four diagnosis codes and wonders whether to check them one at a time or all together. The Intake & Assessment subskill of Anthropic's Prior Authorization Review skill (anthropics/healthcare) answers with both, depending on the tool. Validation of ICD-10 diagnosis codes happens once, for every code, through the ICD-10 MCP connector:

```
icd10_validate(codes=[...])
```

Claude is told not to call `icd10_validate()` multiple times. Details such as description, billable status and chapter come from a second tool, called separately for each code:

```
icd10_get_details(code="...")
```

That tool takes a single code only, so passing it an array is listed as a mistake. For four codes, the pattern is one validation call followed by four detail calls.